# From Tier Choice to Registration: The Later Steps of the custom-connector Skill

The `custom-connector` skill in Anthropic's Claude for Manufacturing plugin connects a plant system by working down a seven-tier access ladder. Once the ladder has been researched and the finding reported, the skill directs Claude through a fixed sequence.

**Step 5: pick the tier and record why.** Claude writes down which tier was chosen, the reason, and what was ruled out on what evidence. The skill ranks this decision record above the code, since the next engineer reads it and it stops the same question being re-litigated in three months.

**Step 6: handle credentials.** Access uses the narrowest scope that does the job and stays read-only unless a write is genuinely required and approved. Only tokens and OAuth are allowed, never a password. The account is a dedicated integration user rather than a personal login, so revoking access locks no person out.

**Step 7: build scoped.** Only the entities defined in Step 2, where the need was scoped, get built. The skill reasons that a narrow connector is easier to secure, easier to reason about, and far less likely to break on a vendor update.

**Step 9: map.** After Step 8 gates write paths, the new system is mapped onto the plugin's consolidated dataset schema, so downstream skills read it without knowing it is new.

**Step 10: test.** Claude pulls actual records, displays them, and asks whether anything expected is missing.

**Step 11: register.** Registration happens only after Step 10 passed on real records. The entry states concretely what the connector reaches, what it cannot do, how it refreshes, and which skills it now unblocks. Step 12, on how the connector will break, closes the sequence.